Every freelancer on an invoicing platform chats with the same Claude-powered helper, and the developer wants each request tied to the person who made it. Her stopgap pastes an account name at the top of the prompt.

User profiles on the Claude API are the fitting feature, and the C# SDK handles them without a beta endpoint. `client.UserProfiles` has three methods: `Create(...)` makes a profile, `Retrieve(id)` fetches one, and `List()` lists them. The id that comes back is passed as `UserProfileID` on the non-beta `MessageCreateParams`:

```csharp
var message = await client.Messages.Create(new MessageCreateParams
{
    Model = "claude-opus-5-6",
    MaxTokens = 1024,
    UserProfileID = profileId,
    Messages = [ new UserMessageParam { Content = "Draft a payment reminder" } ],
});
```

Here `profileId` holds the id returned for that freelancer's profile. The property name ends in a capitalized `ID`.